The owner of a small furniture shop spends each morning working through customer support by hand in Zoho Desk and wonders whether Claude could be connected to that work. The Claude marketplace lists a plugin that fits, named Zoho Desk and described as "Zoho Desk MCP for Customer Support Automation". According to its listing, the plugin automates Zoho Desk customer support workflows, and it does so with MCP tools for managing three kinds of things: tickets, contacts and knowledge base articles. Each tool is a named operation, such as `createTicket`, `getContact` or `sendReply`. To set it up, the shop owner opens the Zoho Desk page in the Claude marketplace and uses its "Add to Claude" link, which opens in a new tab.